**How many skills come with the MLflow Skills plugin, and what ground do they cover?**

Eleven. The MLflow Skills plugin for Claude Code provides 11 specialized skills for working on AI agents with MLflow, the open-source observability and evaluation platform. Together they cover the whole agent improvement loop. At the start of that loop, the skills add tracing to your code. In the middle, they handle systematic evaluation of the agent. At the far end, they fix specific issues, and that fixing comes with regression tests. The plugin's marketplace listing summarizes the same loop as instrument → trace → evaluate → iterate → validate.